A consultant moving a bank's .NET application worries about learning halfway through that its libraries come from somewhere unexpected. Check 3a of the `modernize-preflight` command, in Anthropic's code-modernization plugin, tells Claude to read the build definition first, because something already builds the system. Claude looks for the CI or pipeline definition (`azure-pipelines.yml`, `Jenkinsfile`, `.github/workflows/`, `.gitlab-ci.yml`, build JCL procs, a `Makefile`) and for build configuration above or beside the source: `Directory.Build.props` and `nuget.config`; a parent POM, `settings.xml` or `.mvn/`; a private-registry `.npmrc` or `pip.conf`; a root `build/`, `eng/` or `scripts/`.

The command calls this the most honest record of the pinned toolchain, where dependencies really come from and what a naive build skips. Claude quotes the pinned version and the dependency source and flags anything bespoke, such as a homegrown binary-resolution scheme.